`BetaToolError` is the exception that controls error content in the Claude C# SDK's beta tool runner. Throw it from inside the tool body, and the runner converts it to a `tool_result` with `is_error: true` and the content you supplied. It matters because the C# runner exposes no hook for inspecting a tool result before it goes to Claude.

```csharp
// Inside the tool's Run body
catch (HttpRequestException ex)
{
    throw new BetaToolError($"Weather service unavailable: {ex.Message}");
}
```